Different kinds of machine fault tend to leave different traces in sensor logs. Progressive wear of a bearing, tool or belt typically shows as a steady climb. A discrete event, such as a part letting go, a changed setting or a moved fixture, typically shows as a step change. An intermittent fault, the hardest to catch and the most valuable once caught, typically appears as an excursion that then recovered. The mapping comes from the evidence reference of the breakdown-diagnosis skill in Anthropic's Claude for Manufacturing plugin.